**Where a progress reminder goes in the conversation**

A reminder for a silent Claude agent is placed after the tool results. By then, the Python loop has stored the assistant response, confirmed that `stop_reason` is `"tool_use"` (otherwise it breaks), and added the `tool_result` blocks in a user message. Two conditions must hold: enough silent steps have passed, and the reminder cap has not been reached.

```python
if quiet_steps >= QUIET_LIMIT and reminders < MAX_REMINDERS:
    messages.append(
        {"role": "system", "content": REMINDER, "clear_at": "next_user_message"}
    )
    quiet_steps = 0
    reminders += 1
```

Sending restarts the silence count and uses up one reminder. The appended entry is a turn-scoped system message, as used in the Claude API's beta quiet-agent reminder pattern.